**Q: I stopped our code from trimming old tool results, and things feel better. Is that enough to call it fixed?**

Not yet. A preserved-thinking fix on the Claude API needs numbers from before and after that single change. Compare break share (the share of conversations where an edit invalidated earlier `thinking` blocks) and first-break turn, on the model you run, such as Claude Mythos 5.2. Add the eval score if you have an eval. With those figures the change counts as "applied and measured". If the fix affects model behavior and no eval exists, tag it "needs an eval"; safety fixes are the exception. Keeping one cause per diff lets you attribute the difference, then keep or revert.